At a university research office, the administrator who looks after Claude Desktop keeps a spreadsheet of the add-ons her team has tested and approved. She emails it to staff each term and wonders whether the app has its own way to hold a list of approved ones.

Claude Desktop supports desktop extensions, and it has a desktop extension allowlist, meaning a list of the extensions that are allowed. The allowlist is something that can be enabled. The Claude Help Center covers both turning it on and working with it in the article "Enabling and using the desktop extension allowlist". She can find that article in the Claude Desktop collection, under the Desktop extensions heading.